A technical writer is preparing an internal cheat sheet for colleagues who build sales demos. A teammate told her that the demo plugin they use with Claude has "a handful of request tools," and she needs the exact names and the count.

The plugin is Reprise, listed on the Claude marketplace for building product tours and live sales demos. Its clone request tools, the ones that start with `clone_request_`, number six:

```
clone_request_analyze
clone_request_content
clone_request_content_write
clone_request_get
clone_request_search
clone_request_set_active
```

Two of the names are nearly the same: `clone_request_content` and `clone_request_content_write` are separate tools and each gets its own line. She should also keep `clone_request_get` apart from `clone_get`, a different Reprise tool whose name lacks the word "request."